# Troubleshooting: Claude API responses stop mid-sentence after a latency fix

**Symptom.** A team lowered `max_tokens` in its Messages API requests to make Claude respond faster. Some responses now end partway through a sentence, and a few end partway through a word.

**Cause.** The `max_tokens` parameter is a hard ceiling on the length of the generated response. Once the response reaches that many tokens, the API cuts it off wherever it happens to be. The application might then have to post-process the truncated text.

**What the team got right.** Token count does drive latency. Claude responds sooner when it has fewer tokens to process in the prompt and fewer to generate in the output.

**Fixes.**

- Check whether the task suits a tight cap. Capping with `max_tokens` is a blunt technique, and it usually fits best with multiple-choice or short-answer responses, where the answer comes at the very start.
- For prose such as summaries, request brevity in the prompt. Tell Claude to be concise, or to reduce its verbosity if unwanted length persists.
- Phrase the limit as "answer in three sentences" or "write one paragraph". A limit such as "under 50 words" is less effective, because language models count tokens and not words.
- Look for savings on the input side too, by removing redundant information and unnecessary detail. Keep the instructions clear, since Claude has no context on the use case and might not infer what was meant from a vague prompt.

Expect to run a few experiments before prompt clarity, output quality and token count are in balance.